Fatima administers an AI assistant for a hotel chain. Front-desk staff should be able to search reservations, while only managers should see the operation that issues refunds. Her workaround so far has been to run two separate servers, one per role.

A single Model Context Protocol (MCP) server can handle both. In version 2026-07-28, clients discover tools (operations a language model can invoke) through a `tools/list` request, and the set returned MAY vary by the authorization presented on that request. The server can, for example, return only the tools that the caller's granted scopes permit. This is allowed because credentials are per-request input, not connection state. The distinction matters: the tool set MUST NOT vary per-connection or as a side effect of other requests on the connection. Fatima's server should decide from the credentials on each request.